**Q: How is Claude meant to use the before/after samples in the Brand Voice plugin when enforcing a brand's voice?**

The brand-voice-enforcement skill in Tribe AI's Brand Voice plugin tells Claude to calibrate against them in five steps:

1. Match the content type to the closest example. The set covers a cold outreach email, a follow-up email, an enterprise proposal executive summary, a LinkedIn post and an internal Slack message.
2. Note which voice attributes are most active for that type.
3. Apply the tone settings: formality, energy and technical depth.
4. Check the "We Are Not" boundaries, so that the content doesn't cross them.
5. Verify terminology compliance, meaning preferred terms are used and prohibited terms are absent.

The samples describe a fictional company, so their specifics are replaced with the user's own.